Anthropic's Influencer Marketing team uses Claude to write scripts for influencers and podcasts, as reported in the company's January 26, 2026 article on how its marketers build with Claude. Anthropic put the benefit at 100+ hours per month, time freed up for the team to focus on higher-value work. The team was one of five marketing groups listed alongside growth marketer Austin Lau as finding similar results.